`vimInsertModeRemaps`, the Claude Code setting that maps two-key INSERT-mode sequences to Escape in vim editor mode, has a narrower scope than settings allowed in any file. It can go in user settings (`~/.claude/settings.json`) or in the managed settings that an organization deploys. The project file `.claude/settings.json` and the local file `.claude/settings.local.json` are outside its scope, so a repository can't remap your keystrokes.